The reliable knowledge cutoff of a Claude model is the date through which its knowledge is most extensive and reliable. Claude Opus 5.6 and Claude Sonnet 5.6 both have a cutoff of October 2026. Claude Fable 5.2, Claude Mythos 5.2 and Claude Haiku 5.5 have a cutoff of June 2026, four months earlier. Although Claude Mythos 5.2 is priced above Opus 5.6 and Sonnet 5.6, its reliable knowledge ends sooner than theirs.